**Quality probe: the frontier tier's role beside the grid**

A quality probe is the role given to a frontier Claude tier, where one exists above the default top row of a model × effort grid. The tier sits outside the grid as an extension and is not treated as a cost candidate. Its price has repeatedly exceeded the top row's medium-effort cell, and in one measured migration it ran about 7× the eventual winner. The cost-plausibility screen, which projects each tier's low-effort cost, decides per workload whether this placement applies.